An animal shelter's matching agent pairs adopters with pets using the biggest Claude model the volunteer developer could pick. The task looks simple, and the plan is to swap in a faster model over lunch.

A model larger than the task needs is a real source of wait on the Claude API, but two cautions apply. A faster model isn't automatically a faster task: what counts is time per completed match, across all of the agent's calls. And moving to another model is a migration, not a quick edit. The method is to sweep model and effort together on the eval, trying combinations of the two and recording quality and seconds for each. The current setup runs beside the candidates on the same tasks in the same run, twice, so the gap between its two runs shows the noise.